**`efs_edc_20261119` as the `policy` for an eligibility lookup**

`efs_edc_20261119` is the `policy` value that a platform passes to get Anthropic's eligibility list for Enterprise Frontier Safeguards (EFS). The check works the same on Amazon Bedrock as on Claude Platform. With `limit=1`, the beta Python SDK method below yields the newest list. Each entry in `page.data` has an `id` that starts with `elst_`, along with `file.size_bytes` and `file.sha256`.

```python
import anthropic

client = anthropic.Anthropic()

page = client.beta.user_profiles.eligibility_lists.list(
    policy="efs_edc_20261119",
    limit=1,
)

for version in page.data:
    print(version.id, version.file.size_bytes, version.file.sha256)
```